Before moving a beekeeping advisor from `claude-sonnet-4-6` to `claude-opus-5-5`, its developer hesitates. Users currently get a text message when the agent finishes analyzing hive notes and waits for a reply. Could the newer model lack those notifications, or offer them on different terms?

The texts are driven by webhooks, notifications of major state changes that remove the need to poll. The API listed as supporting them is the Managed Agents API, where they cover all models, and their status is beta on every one. Both `claude-sonnet-4-6` and `claude-opus-5-5` are supported Managed Agents models, as are `claude-haiku-5-5` and `claude-fable-5-2`, so the switch changes neither availability nor status.

Subscriptions are defined by event type: an endpoint registered in the Claude Console receives the `data.type` values it lists, here `session.status_idled`. The required beta header remains `managed-agents-2026-04-01`, on the Claude API and on Claude Platform on AWS.